To learn why the prompt cache could not fully reuse the prefix of a prior request, a developer using the Claude API's beta Messages API can turn to request-level diagnostics. The prior request is identified by `diagnostics.previous_message_id`. That previous response id, used for prompt-cache divergence reporting, is what `BetaDiagnosticsParam` currently carries, while the explanation of the incomplete reuse is the content of the `BetaDiagnostics` object.